An agent that checks circuit-board layouts is moving onto an electronics firm's own infrastructure. The developer copies the old setup file, with its list of software to install and its network rules, and wonders which parts to carry over.

Neither part applies. In Claude Managed Agents (beta), an environment created with `POST /v1/environments` can be self-hosted, and its `config` is then only the type:

```json
{"type": "self_hosted"}
```

The `networking` and `packages` settings do not apply to a self-hosted environment.

One consequence is easy to miss. A self-hosted environment does not limit the `web_search` or `web_fetch` tools. If the firm wants those tools constrained, the controls are in the agent toolset, where `enabled: false` turns a tool off and `allowed_domains` or `blocked_domains` restricts it per tool.